A data engineer at an insurance-software vendor plans a nightly export of several thousand agent sessions and hopes to pull them all in one request by asking for 5,000 results.

That number is above what the Claude API allows. On List Sessions (`GET /v1/sessions`, Managed Agents beta), the optional `limit` query parameter is an int32 number that sets the maximum number of results to return, and its highest value is 100. She should ask for 100 and then fetch further pages:

```bash
curl "https://api.anthropic.com/v1/sessions?limit=100" \
    -H 'anthropic-version: 2026-10-21' \
    -H 'anthropic-beta: managed-agents-2026-04-01' \
    -H "Authorization: Bearer $ANTHROPIC_API_KEY"
```

Each response includes `next_page`, an opaque cursor. Her export passes it back in the `page` query parameter and repeats until `next_page` is null, which means no more results remain.